Developers who want the quickest route to receiving Zoom RTMS media (audio, video, transcripts, chat and screen share from meetings, webinars or Video SDK sessions) are pointed to the official `@zoom/rtms` SDK. That recommendation, which calls the SDK the fastest way, comes from the SDK Quickstart. The quickstart belongs to the RTMS skill of the Zoom plugin, a partner-built Claude plugin published in the GitHub repository anthropics/knowledge-work-plugins.